**Relativity plugin: workspace creation job tools**

The Relativity plugin for Claude lists two tools for RelativityOne workspace creation jobs in addition to its tool for creating a workspace:

```
relone_create_workspace
relone_get_workspace_create_job
relone_wait_for_workspace_create_job
```

Going by their names, `relone_get_workspace_create_job` gets a workspace creation job and `relone_wait_for_workspace_create_job` waits for one. Both appear among the 24 tools on the plugin's Claude marketplace page.